**Environment setup for "Using Haiku as a sub-agent"**

The Claude Cookbook recipe "Using Haiku as a sub-agent" begins with a `%pip install` command for four packages: `anthropic`, `IPython`, `PyMuPDF` and `matplotlib`. PyMuPDF is then imported under the module name `fitz`. The Claude API client comes from the Anthropic Python SDK: the recipe imports the `Anthropic` class from the `anthropic` package and instantiates it without arguments, storing the result in `client`.

```python
%pip install anthropic IPython PyMuPDF matplotlib

import fitz
from anthropic import Anthropic

client = Anthropic()
```